"More human-like, creative content" is how one executive described what Claude helped his company deliver, in an Anthropic case study from the time the company used Claude 3 models. He called quality and creativity critical in content creation and stressed that marketers must be able to have confidence in generated outputs. The executive was Kyle Coleman, Chief Marketing Officer of the go-to-market AI platform Copy.ai.